**Q: I'd rather not hardcode the project and workspace in every script. Is there one place to set them that both the SDK and the `ant` CLI read, for Claude Models on Google Cloud (Anthropic managed)?**

Yes, two environment variables do it. Both the beta SDK client for this offering (`AnthropicGoogleCloud`) and the `ant` CLI pick them up:

```bash
export ANTHROPIC_GOOGLE_CLOUD_PROJECT="my-project-id"
export ANTHROPIC_GOOGLE_CLOUD_WORKSPACE_ID="wrkspc_01AbCdEf23GhIj"
```

The first holds your Google Cloud project ID. The second holds the workspace ID, shown in the Claude Console under **Settings > Workspaces**. Keep `ant` on the latest version. A version that lacks support for Claude Models on Google Cloud (Anthropic managed) ignores these variables, then either fails with an authentication error or sends the request to the Claude API with another credential you've set up.